**Did Claude really edit the file?**

*Claude tells me in plain words that it updated `notes.md` in the code execution sandbox. I'd rather look at the real outcome than the narration. Where in the Claude API response is it?*

Look for the `text_editor_code_execution_tool_result` block, which holds the results of file operations. It corresponds to `text_editor_code_execution`, the capability for creating, viewing and editing files that Claude gains when you declare the code execution tool.

The sentence you read came from a `text` block, where Claude's explanation goes. The action itself, meaning what Claude is doing, is recorded in a `server_tool_use` block. These blocks are interleaved in one response, so select them by type.